Not every file reference in a remote session's tool input comes with matching text in the tool result. Uploads and attachments never have it. Text sent to a connector can lack it when, for instance, the session ran on a self-hosted runner pool, the text was edited before sending, the call was denied, or the user stopped Claude while it was running. Otherwise, in organizations where Claude passes connector text by file, the Claude Enterprise Compliance API transcript pairs each `sha256:<hash>:<path>` value in `input` with one closing entry headed `[Text from file sha256:<hash>:<path>]`.